`workflow_run.phase_ended` is the Claude Managed Agents (beta) event sent when a phase of a dynamic workflow run ends. Its payload has three identifiers: `workflow_run_id`, `workflow_run_phase_id` and `phase_started_id`. The last of them, `phase_started_id`, links this end to the phase's start, which was reported by a `workflow_run.phase_started` event.